`CLAUDE_CODE_ENABLE_TODO_TOOLS=1`, exported before you start Claude Code, turns on the task-tracking tools where they are off by default. Naming one of those tools in `--allowedTools` does the same:

```bash
CLAUDE_CODE_ENABLE_TODO_TOOLS=1 claude
claude --allowedTools TaskCreate
```

A third route is listing the tools in `--tools`. That flag restricts the session's built-in tools to the ones it names, so include the other built-in tools you use as well. The Agent SDK's `allowedTools` and `tools` options work the same way as the two flags.